The opening request and the loop limit are configured at different levels in Java. Model, token limit, user message and tool (here a predefined `getWeather`) go on a `MessageCreateParams`. That object and the iteration cap go on a `ToolRunnerCreateParams`. Passing the latter to `toolRunner(...)` yields a `BetaToolRunner`, the Claude API's beta helper that runs the tools Claude Opus 5.6 calls in this example.

```java
MessageCreateParams initial = MessageCreateParams.builder()
    .model(Model.CLAUDE_OPUS_5_6)
    .maxTokens(1024)
    .addUserMessage("Compare the weather in Miami and Chicago.")
    .addTool(getWeather)
    .build();

BetaToolRunner runner = client.beta().messages().toolRunner(
    ToolRunnerCreateParams.builder()
        .initialMessageParams(initial)
        .maxIterations(10L)
        .build());
```